# Troubleshooting: Claude can't reach a user's tools through a connector

A connector gives Claude access to a tool that a team uses, such as Google Drive, Slack, Salesforce or GitHub. Access passes through three gates, and the symptoms below map onto them.

**Symptom: the user doesn't see the connector.** First confirm that an admin has enabled it org-wide, which is the first gate. Then look at the user's role, the second gate. On Claude Enterprise plans, a person on a custom role sees only the connectors that their roles include, while a person on a built-in role sees every connector enabled org-wide.

**Symptom: the connector is visible, but Claude can't reach the data.** The third gate is the user's own account. Each person links it individually, unless the organization has set up managed authorization through its identity provider. Until the connector is authenticated, the tools and data behind it stay out of Claude's reach.

**Symptom: Claude finds a record for one colleague but not for another.** This is expected when their permissions differ. Claude can access only the data that falls within the requesting user's existing permissions, and enabling a connector does not open up everyone's data.

**Prevention.** Anthropic advises scheduling authentication instead of leaving it to chance. At launch, put a 10-minute hold on calendars or keep a rotation of teammates available for setup help. For people who join later, the suggested Day-1 checklist covers it:

1. Install the Claude desktop app, if the work needs files and applications on their computer or the organization requires it.
2. Authenticate 3 connectors.
3. Install the department plugin, a package of skills (task instructions for Claude) and connectors.
4. Run that plugin's flagship skill.